# The npm plugin source in Claude Code marketplaces

A Claude Code plugin marketplace is defined by a `marketplace.json` file with one entry per plugin. Each entry carries a plugin source, which tells Claude Code where to fetch that plugin. A plugin published as an npm package uses the `npm` source type.

Three fields describe the package. The `package` field identifies it in one of three ways: a registry name like `@<SCOPE>/<NAME>`, the same name with a version attached like `@<SCOPE>/<NAME>@2.0.0`, or an `https` link to the package's tarball file. The `registry` field gives a registry URL when the package doesn't live on the default registry. The `version` field holds a version, a semver range, or a dist-tag.

`version` applies only when `package` is a package name with no version appended. If such an entry leaves `version` out, Claude Code fetches `latest`.

```json
{
  "name": "formatter",
  "source": {
    "source": "npm",
    "package": "@<SCOPE>/<NAME>",
    "version": "^2.0.0",
    "registry": "https://npm.example.com"
  }
}
```

This entry asks the registry at `https://npm.example.com` for a release of the package that satisfies the range `^2.0.0`.

The fetch itself goes through the npm client on the user's machine, but it differs from an ordinary package install in two ways. Install scripts such as `preinstall` and `postinstall` never run, and the package's dependencies aren't installed during the fetch. Dependencies arrive only through a separate step: when a supported lockfile sits beside the package's `package.json`, Claude Code installs those Node.js dependencies afterward, again with scripts disabled. A plugin author therefore can't count on a `postinstall` script to prepare files that the plugin needs.